**Update Plugin with curl**

Update Plugin, in the Claude Enterprise Plugins API, changes and pins the version of an organization-owned Plugin that members are served. `$ANTHROPIC_API_KEY` must hold an Admin API key with the `write:plugins` scope, and `$PLUGIN_ID` the Plugin's `plugin_` ID. The pin cannot currently be undone.

```bash
curl https://api.anthropic.com/v1/organizations/plugins/$PLUGIN_ID \
    -H 'Content-Type: application/json' \
    -H 'anthropic-version: 2026-10-21' \
    -H "Authorization: Bearer $ANTHROPIC_API_KEY" \
    -d '{"served_version_id": "pluginver_01KaZmQpRsTuVwXyZ2b4c6d8"}'
```